Triggering an Agent Skill does not make Claude read everything in its folder. In Anthropic's PDF example, only the main instructions in `SKILL.md` load at that point. The form-filling guide (`FORMS.md`), the API reference (`reference.md`) and the usage examples (`examples.md`) wait until they are needed. Code lives under `scripts/`: `fill_form.py` fills forms, `validate.py` handles validation, and the utility `analyze_form.py` is run without being loaded. All of these files together make up the `pdf/` Skill directory.